To avoid losing events when a Claude Managed Agents stream drops, overlap two sources: the live SSE (Server-Sent Events) stream, which has no replay, and the session's event history list. Order matters. Connect the stream before requesting the history, hand the history to the application first, then continue with live events, skipping any event ID already delivered. Repeating these steps each time the client connects or reconnects is known as the consolidation pattern.